# Handover note: the Kustomize-managed tunnel named `tools-tunnel`

Sam, you own the next edit to our Claude Enterprise MCP tunnel while I'm away. Here is what differs from the stock commands.

**The name.** Helm commands for an MCP tunnel assume `values.yaml` and the name `mcp-tunnel` unless a step says otherwise. Our install name is `tools-tunnel`, so that name replaces `mcp-tunnel` in each step and command, including those in any linked procedure you follow.

**The tool.** We deploy rendered manifests. Edit `values.yaml`, stay in the directory that holds it, and render the chart at the version and digest that we verified:

```bash
helm template tools-tunnel \
  oci://us-docker.pkg.dev/anthropic-public-registry/charts/tunnel:<chart-version>@<chart-digest> \
  -n tools-tunnel \
  -f values.yaml > rendered.yaml
```

Deploy the result through Kustomize, or with `kubectl apply -f rendered.yaml`. Afterward, watch it:

```bash
kubectl -n tools-tunnel rollout status deployment/tools-tunnel
kubectl -n tools-tunnel get pods -l app.kubernetes.io/component=gateway
```

If a procedure gives no instructions for `kubectl apply` or Kustomize, use the Helm ones. Argo CD installs follow the same fallback.

**The risky part.** Your ticket edits the egress policy. On Kubernetes, that value and every other `networkPolicy` value take effect on running pods the moment they are applied. A wrong egress rule drops those pods' connections before `rollout status` can tell you anything, so check the rule before you apply it.

**The last step.** This edit stands alone and is not part of a larger procedure, so finish by testing the tunnel with a tool call.